**We're rolling back the project coordinator in Claude Desktop on 3P. What will people still have afterward?**

After you turn off the managed-configuration key `projectCoordinatorEnabled`, people keep their projects and their tasks. Project chats become read-only: users can read them but can't send messages there.

File cleanup changes as well. With the coordinator off, **Free up space** deletes a thread's files together with the thread, so tell users before they run it.

Scheduled tasks aren't stopped by this rollback. They keep running, even in paused projects. If you want them stopped, turn off `scheduledTasksEnabled`, the separate key that controls scheduled tasks.